On a whiteboard, Kenji has drawn three boxes on the left (a chat interface, a code editor and a custom AI application) and three on the right (a file system, some development tools and the team's productivity tools). The arrows between them cross in every direction, and he wants a cleaner architecture.

The Model Context Protocol (MCP), an open-source standard, belongs in the middle of that drawing. MCP sits as a standardized protocol between two groups. One side holds AI applications: chat interfaces, IDEs and code editors, and other AI applications. The other side holds data sources and tools: data and file systems, development tools, and productivity tools. Kenji should redraw the picture with MCP as the central box and put double-headed arrows on both of its sides, because data flow is bidirectional between the applications and MCP, and also between MCP and the data sources and tools.